Square brackets and quotation marks are showing up on the screen of a planetarium's lobby kiosk, wrapped around what should be a clean fact about Saturn. The developer printed the reply's main field and assumed that it held a plain string.

The Claude Messages API returns a JSON object with `type: "message"` and `role: "assistant"`. Its `content` field is an array of blocks. The words themselves are in the `text` field of a block whose `type` is `"text"`:

```json
"content": [
  {
    "type": "text",
    "text": "..."
  }
]
```

With the Anthropic Python SDK, where `message` is the result of `client.messages.create`, the kiosk code loops over the blocks and prints only the text:

```python
for block in message.content:
    if block.type == "text":
        print(block.text)
```

When debugging from a terminal, the developer sees the same response fields whether the request goes through cURL or through `ant messages create` in the `ant` CLI.